Rene Hangstrup Møller used Claude across the full pipeline of Virtual Puppet Theater, his webcam puppet-show app from the Built with Opus 4.7 Claude Code hackathon: concept discussion, planning and code writing. He kept direction, architecture, review and decision-making for himself. The app's visual output is handled by Opus 4.7's spatial reasoning, refined through a screenshot-based feedback loop. As of Anthropic's June 15, 2026 profile of the winners, Rene had no product plans for the project, whose source code is available on GitHub under MIT licensing.